The last piece of a board-game rules helper on Azure Container Apps is the Python client. Its developer has a working function, `fetch_entra_token`, that returns the app's Microsoft Entra token as a string, and has the IDs from the Claude Console in environment variables. She has no API key to pass and wants to know what replaces it.

With Workload Identity Federation, the Anthropic Python SDK takes a `WorkloadIdentityCredentials` object as `credentials`:

```python
import os
import anthropic
from anthropic import WorkloadIdentityCredentials

client = anthropic.Anthropic(
    credentials=WorkloadIdentityCredentials(
        identity_token_provider=fetch_entra_token,
        federation_rule_id=os.environ["ANTHROPIC_FEDERATION_RULE_ID"],
        organization_id=os.environ["ANTHROPIC_ORGANIZATION_ID"],
        service_account_id=os.environ["ANTHROPIC_SERVICE_ACCOUNT_ID"],
        workspace_id=os.environ.get("ANTHROPIC_WORKSPACE_ID"),
    ),
)

message = client.messages.create(
    model="claude-opus-5-6",
    max_tokens=1024,
    messages=[{"role": "user", "content": "Explain how to score a tie."}],
)
```

The function itself is passed, not its result, and the SDK calls it again for each refresh of the Anthropic access token.